**With Claude's Linked billing, whose identity do my API requests use once the customer has approved?**

I assumed I'd be calling the Claude API as the customer from then on.

**Answer:** That assumption is off. In Linked billing, a beta feature on the Claude API, your back end keeps sending requests as your own operator service account, which is set up as part of your OAuth app. What directs the charge is the user profile, the record in your organization that stands for that customer. A request that bills the customer names that profile by carrying its ID, and Anthropic uses the ID to determine whom to bill. So the caller is your service account, and the payer is the Claude organization connected to the profile you named.